A property insurer's pricing assistant runs flood simulations for three postal zones at once. The outputs come back as "Done, moderate risk" or "Error: data missing", with no hint of which zone each one covers.

The assistant grew out of Anthropic's tutorial for an async tool loop on the Claude Messages API, in which slow calls run in the background and their final output arrives later. Adapting that program starts with replacing its stand-in tools, `run_tests` and `list_packages`, with the application's own. The replacements should keep one habit of `run_tests`, whose output begins with the package's name. Each tool repeats what identifies the work, in errors too. A failed simulation in Python then looks like this:

```python
{
    "type": "tool_result",
    "tool_use_id": tool_use_id,
    "content": "Zone 4410: elevation data is missing.",
    "status": "failed",
}
```

Successful results lead with the zone in the same way.